The example bank of launch-your-agent, a Claude Code skill that interviews founders and builds agents on Claude Managed Agents, gives Claude instructions for using its contents. When the interview opens, Claude is to offer the 2–3 closest archetypes (sample kinds of agent) as concrete examples of what an agent can be. If the founder's problem resembles an official cookbook, Claude is told to lift that cookbook's config shape, meaning its tools, resources and event flow, rather than invent one. The cookbook link then goes into NEXT-DIRECTIONS.md as the founder's "go deeper" reading.